**Timeline: how srt's Windows profile grant protects a moved credential store**

The Anthropic Sandbox Runtime (srt), in its Windows alpha, has a profile read grant whose exclusion list protects each tool's credential store at its default location. This sequence shows what happens when a user's environment moves a store to another place inside the profile.

**The first grant.** `srt-win profile grant` reads certain variables from the environment it runs in and protects what they name: `CARGO_HOME` (its `credentials` and `credentials.toml`), `GRADLE_USER_HOME` (its `enterprise\keys.properties` and `develocity\keys.properties`), `GNUPGHOME`, `DOCKER_CONFIG`, `AZURE_CONFIG_DIR`, `GH_CONFIG_DIR`, `AWS_SHARED_CREDENTIALS_FILE`, `AWS_CONFIG_FILE`, `NETRC`, and each file in `KUBECONFIG`. This run sets an entry on every file under the granted directories and on the excluded ones. On a large profile it can take minutes, and no other session of that user can start until it ends.

**After the grant.** The protected places appear as `env_exclusions` in `srt-win profile status`. A store moved by any other variable is not followed and has to be added with `--exclude`.

**A variable is set later.** Nothing changes until the next `srt-win profile grant`. Until then a moved cargo home is not offered as `CARGO_HOME`, and the status output says so under `env_withheld`.

**The next grant.** The new variable takes effect. As a refresh, this run reads one access list per recorded path and writes only what changed.

**A variable changes or disappears.** Earlier entries remain. No later run drops them, even one using `--replace-excludes`.

**The grant is forgotten.** Only at this point does the recorded protection end.